**Testing a prompt that has examples**

A manual test of a Claude prompt with examples means sending the prompt a few times, each time with a message that isn't among the examples. For each reply, check the format and tone. Also check that Claude didn't make anything up or copy other details from the examples. With a review-reply prompt on Claude Platform, you would submit several reviews that the examples don't contain and read each draft against those points.